In Anthropic's `ant` CLI, the `ant auth login` command creates an OAuth profile through a browser sign-in, but it doesn't apply to two cloud platforms. Claude Platform on AWS (`ant` 1.42.0 or later, and a newer version for `ant apply`) is set up with `AWS_REGION` and `ANTHROPIC_AWS_WORKSPACE_ID`. Claude Models on Google Cloud (Anthropic managed) is set up with `ANTHROPIC_GOOGLE_CLOUD_PROJECT` and `ANTHROPIC_GOOGLE_CLOUD_WORKSPACE_ID`. Each platform also has matching flags. On both, another credential such as an exported `ANTHROPIC_API_KEY` can outrank the platform settings.